**Token cost of Claude Code artifacts**

Generating a Claude Code artifact, a live page published from a session to claude.ai, uses output tokens like any other response. A styled page is more token-intensive than the same content shown as terminal text. The main contributors are inline CSS, JavaScript for interactive controls, and especially images embedded as data URIs. Three habits lower the cost: draw diagrams in SVG or in HTML and CSS instead of embedding raster images, leave out interactivity you don't need, and have the page summarize large datasets instead of inlining them in full.